Provisioning automation can change a Claude workspace's rate limits from code instead of through the Claude Console. Both setting an override and clearing one go through the same call in the Admin API's Rate Limits API, made for one rate limit group at a time. Send a `POST` request, with Admin API credentials, to `/v1/organizations/workspaces/{workspace_id}/rate_limits/{rate_limit_id}`. Claude Platform on AWS doesn't support this operation.